An application that already logs through winston, pino, bunyan, consola, signale or @std/log can have the Anthropic TypeScript SDK write to that same library. Out of the box, `@anthropic-ai/sdk` sends its log output to `globalThis.console`. Those six libraries are examples, and most other logging libraries are supported as well. To redirect the output, hand your logger to the client constructor in the option named `logger`, as this example does with pino:

```typescript
import pino from "pino";

const logger = pino({ level: "debug" });
const client = new Anthropic({ logger: logger.child({ name: "Anthropic" }) });
```